To compare models for a car-rental support agent, an analyst divides every input price by ten to estimate what re-reading the cached policy text will cost. That shortcut matches Claude Opus 4.7, whose prompt cache reads cost 10% of base input price, or $0.50 per million tokens. It overstates the cost on eight other models.

The read rate is 5% on Claude Opus 5.6, Claude Opus 5.5, Claude Sonnet 5.6 and Claude Sonnet 5.5. It is 2.5% on Claude Fable 5.2, Claude Mythos 5.2, Claude Fable 5.1 and Claude Mythos 5.1.

Corrected figures per million cached tokens read: Claude Opus 5.6 is 5% of $4, or $0.20. Claude Sonnet 5.6 is 5% of $2, or $0.10. Claude Fable 5.2 is 2.5% of $8, also $0.20. The analyst's model needs a read rate stored per model.